Fifteen SQL queries in a single session drew together live data from six engineering systems at Zapier, with the goal of finding operational bottlenecks across engineering. The systems were incident tracking, Jellyfish, OpsLevel, Productboard, Jira, and GitLab, all centralized in a Databricks warehouse linking 11 source systems across the organization. Claude ran the queries in Claude Cowork after AI Automation Engineer Larisa Cavallaro, who described the project to Anthropic, had connected it to Jira, team documentation, Slack channels, and the employee org database.